A regional hospital network is opening a new billing department, and Tomás, who handles its IT onboarding, wants his setup script to make a fresh team for those staff inside the network's Claude Enterprise tenant.

The call he needs is in the Claude API's beta organization endpoints:

```
POST /v1/organizations/rbac_groups
```

This creates an RBAC Group in the Claude Enterprise tenant. Every group made this way gets source type `"direct"`. That label separates it from groups provisioned by an identity provider, which have source type `"scim"` and which the API cannot modify. Once the billing group exists, Tomás can put staff into it with `POST /v1/organizations/rbac_groups/{rbac_group_id}/members`, substituting the new group's ID in the path.